**Q: Code review question: which diffs to our Claude API calls should I flag as likely to invalidate the prompt cache?**

Flag a diff that changes any of these in a conversation that is already cached:

- `effort`
- the thinking configuration
- the `speed` setting
- the system prompt
- a tool definition
- the output format used with structured outputs, which invalidates the cache for that conversation

Reviewers tend to catch prompt and tool edits because the text visibly differs, but `effort`, thinking and `speed` are settings and invalidate the cache too. Treat the list as examples of invalidating changes, not as the complete set. After such a change, the affected part of the prefix is written to the cache again instead of read.